House naming rules at a weather-alerts company say every AWS role must begin with a team prefix. So when the on-call engineer sees Anthropic's setup for connecting the account, he plans to rename the role, and also to try it in a staging account first.

Neither change fits. When linking a cloud account in the Verification Portal, the step that grants verification access must be run exactly as the portal shows it, because verification checks for exactly that setup. It must also be run in the account whose ID was entered in the portal, not in a neighboring one. On AWS, the setup creates a role named `AnthropicVerification`, whose only permission is to read its own definition. The engineer keeps that name, runs the setup unmodified in the entered account, and clicks **I've granted access** when it finishes.